**A whiteboard plan for a library assistant**

Before writing any code, Hana wants to sketch how her library app will answer "Is this book on the shelf?" Claude has to check the catalog first, and she is unsure who talks when.

The simplest agent loop on the Claude API gives her the outline in five steps:

1. Send Claude a message with tools available, here a catalog search that she defines.
2. Claude responds with either a final answer or a request to use one of her tools.
3. Her code executes that tool.
4. She sends the result back to Claude.
5. She repeats for as long as the stop reason is `tool_use`.

The stop reason is the value on each response that tells her code what to do next. `end_turn` means Claude is done, and any other stop reason also ends the loop.